**Reference card: fixed and adjustable parts of `/claude-api latency-optimize`**

The claude-api skill's latency guide, opened with `/claude-api latency-optimize`, is concerned with cutting time per completed task in applications built on the Claude API. It should end in one of two things: a shorter wait that the user can trust, or a straight answer to the question asked. A document about latency is not the goal.

*Fixed: six ground rules that hold in every style of use*

| Rule | Requirement |
|---|---|
| Proof | A win needs the project's eval (quality test) to hold and a measured drop in the wait on this workload. |
| Comparison | The current setup and the change are timed within one run. |
| Null results | "Can't tell" is reported for a difference inside the noise, and "no changes recommended" when that is the finding. Both count as results. |
| Approval | Spending and committing each need their own yes. |
| Fresh facts | Anything that can change comes from a page fetched in this session. |
| Reporting | Seconds, quality and cost appear together. |

The fresh-facts rule applies to availability, parameters, headers, limits and prices. Neither memory nor the guide itself is accepted for these. Every lever (a type of change that may shorten the wait) names its row in the skill's list of live sources, and a fetched page overrides the guide when they disagree.

*Adjustable: the user's call*

- which changes to examine
- how deep to go
- how often to check in
- what form the answer takes
- when to stop

One question, one idea, a list of options, a link and an unattended search are all intended uses. The work is fitted to how the project already tests and measures things.